**When long-running work meets a default time limit**

A workflow that needs a slow command or a slow hook has to allow for time limits when Claude Code runs in the cloud. The limits are adjustable, so a default that is too short for the job can be changed. The timeouts in question are the ones a Claude Code cloud session applies to commands Claude runs and to SessionStart hooks, a type of hook (a script run at a session lifecycle event).